**Q: Who does what in the Research Desk workshop app? I'm new to multi-agent setups and can't picture how the agents fit together.**

In the Research Desk, a Claude Managed Agents workshop in anthropics/cwc-workshops, you talk to a single agent, the head of research. It staffs the desk by dispatching one filing analyst for each stock ticker. The dispatch is a custom tool call, and the app's own server fulfils it.

Each analyst then hands parts of its work to sub-agent specialists, is graded by an outcome rubric, and writes what it learned into a memory store that is shared and persistent; the README says the desk keeps it forever. On top of the chat, a scheduled deployment turns the desk into a standing weekly memo.